**Context overhead in Anthropic's prompt engineering guide**

Anthropic's guide "Best practices for prompt engineering for 2026" (November 10, 2025) notes that advanced prompt engineering adds context overhead through additional token usage. Examples, multiple prompts and detailed instructions all consume tokens, and the guide calls context management a skill in its own right. It advises using prompt engineering techniques when they make sense and justify their usage.